**Reply to a teammate: four comments on your federation draft**

Hi Tomás,

I read your Terraform draft for connecting our hosted build service to the Claude API with Workload Identity Federation. Four things need to change.

**1. The rule never names us.** That service's token issuer is shared among its customers. Your `anthropic_federation_rule` matches only a branch, so any customer's token with that branch could pass. You said the API would block a rule this broad. It does for certain shared issuers, such as GitHub Actions and GitLab.com, but for others we can't depend on it. Add our organization, project or repository to the match. If we move to GitHub Actions, that means the `repository_id` claim.

**2. You pasted signing keys into the issuer's `jwks` attribute.** Inline keys rotate only when one of us edits the configuration. Remove them so that the issuer finds its keys through OIDC discovery.

**3. `oauth_scope = "org:admin"` won't work here.** Through the API, a rule can have `workspace:developer` or `workspace:inference` and nothing else. A rule with another scope, `org:admin` included, is managed in the Claude Console.

**4. The IDs are literal strings.** The API won't archive an issuer or a service account while an unarchived rule still refers to it. References let Terraform destroy the rule first. Use them for both `issuer_id` and `target.service_account.service_account_id`, along these lines:

```hcl
issuer_id = anthropic_federation_issuer.github.id
target = {
  service_account = { service_account_id = anthropic_service_account.ci.id }
}
```

Swap in your own resource names and send it back to me.